**Running `"between_tools"` thinking and about to prune screenshots. Which blocks do I strip?**

*I've built computer use agents for a while and was counting on the API to clean up for me.*

With that thinking type, the cleanup is yours. The Claude API setting that discards invalidated thinking, `thinking.block_binding.prefix_mismatch_behavior` set to `"drop_block"`, doesn't work when `thinking.type` is `"between_tools"` or `"disabled"`.

If you use either type on a model that accepts it, find the earliest screenshot you pruned and remove every `thinking` block and every `redacted_thinking` block that comes after it. Measure from the earliest removed screenshot, not the latest, and don't overlook `redacted_thinking`. This matters on models with preserved thinking, where removing a screenshot invalidates the later thinking in the history and sending those blocks can return a 400 error.